**What language Claude Code uses for session titles**

A Claude Code session held in a given language gets its generated title in that same language. This matching of title to conversation began on June 12, 2026 with release 2.1.176. Users who prefer titles in one particular language, whatever language the conversation is in, can pin it through the `language` setting.